A video-processing startup wants its agent to run a transcode, query an MCP server and ask a human editor for approval. The developer needs to know how long each step may take.

In Claude Managed Agents (beta) with async tools, calls made from the agent's scripts keep their time limits:

- A `bash` call gets about 5 minutes.
- An MCP tool call gets about 4 minutes, or about 5 if the MCP server keeps streaming its response.
- Other tools that `EnvironmentWorker` or the session tool runner runs get 325 seconds in the latest version of the SDK.
- A custom tool call that the developer's code answers without either helper has no time limit of its own.

The transcode should be split into commands that fit the `bash` limit. The editor's approval suits a custom tool that the startup's code answers directly.